# Review comments on a `requirements.txt` diff for `anthropic` Python SDK 1.x

The pull request upgrades a project from the 0.x to the 1.x `anthropic` Python SDK. One project module now contains `import httpx2`, and nothing in the project uses `httpx` for other services. The proposed diff:

```diff
-anthropic[bedrock]
-httpx>=0.27
+anthropic>=1,<2
+httpx>=0.27
+httpx2>=0.27
```

**Line `httpx2>=0.27`: change it.** `httpx2` is the HTTP library under SDK 1.x, and it has its own version line, which begins at 2.0. A specifier carried over from the old `httpx` pin should never be used for it. Write `httpx2>=2.0`, or match the version that `anthropic` resolved; `pip index versions httpx2` lists the releases.

Declaring `httpx2` is correct here. It would be installed transitively with `anthropic` anyway, but project code imports it directly, and direct imports belong in the declared dependencies.

**Line `httpx>=0.27`: remove it.** `httpx` stays in the manifest only when the project uses it for something other than the SDK, and this project does not.

**Line `anthropic>=1,<2`: restore the extra.** The `[bedrock]` extra was dropped by mistake. The extras `[bedrock]`, `[vertex]` and `[aiohttp]` carry over unchanged from 0.x to 1.x. The range form is the right one for a file that pins by range. A file in compatible-release style would use `anthropic~=1.0` (Poetry: `^1.0`), and a file with exact pins would use `anthropic==<latest 1.x>`.

Corrected result:

```text
anthropic[bedrock]>=1,<2
httpx2>=2.0
```

**Missing step.** Regenerate the lockfile with whichever tool the project already uses, from `uv lock`, `poetry lock`, `pip-compile` and `pipenv lock`.